A nursing instructor named Bea fixed a typo on a slide Claude had built, then spent a minute hunting for a way to save before closing her laptop. She also wasn't sure whether bigger revisions meant starting over.

Claude Slides has no Save button because changes save as you make them. Her typo fix was already kept.

For revisions, a Claude Slides deck can be changed in three ways:

- **By hand:** edit the slide yourself, as Bea did with the typo.
- **With a comment:** leave Claude a comment on one part of a slide, such as a chart or a block of text. Sending a comment to Claude requires edit access to the deck.
- **By asking:** write in the conversation beside the deck, which suits changes to several slides, their order or the overall look.